`tool_removal` in the Anthropic Python SDK is sent through `client.beta.messages.create` with the `inline-tools-2026-09-15` beta. This request to `claude-opus-5-6` keeps `get_weather` in an unchanged `tools` list and withdraws it with a system message after the user turn, using mid-conversation tool changes (beta). The loop prints only text blocks.

```python
client = anthropic.Anthropic()

response = client.beta.messages.create(
    model="claude-opus-5-6",
    max_tokens=1024,
    betas=["inline-tools-2026-09-15"],
    tools=[
        {
            "name": "get_weather",
            "description": "Get the current weather for a location.",
            "input_schema": {
                "type": "object",
                "properties": {
                    "location": {"type": "string", "description": "City name"},
                },
                "required": ["location"],
            },
        },
    ],
    messages=[
        {"role": "user", "content": "Say OK."},
        {
            "role": "system",
            "content": [
                {
                    "type": "tool_removal",
                    "tool": {"type": "tool_reference", "name": "get_weather"},
                },
            ],
        },
    ],
)

for block in response.content:
    if block.type == "text":
        print(block.text)
```